**Q: First time doing this. The user approved my Zoom app and my callback got a code. How do I turn that into a token?**

You exchange it at the token endpoint. The OAuth runbook in the partner-built Zoom plugin for Claude (in the anthropics/knowledge-work-plugins GitHub repository) shows the user auth-code exchange as a POST to `https://zoom.us/oauth/token`. It uses Basic auth built from the base64-encoded client ID and secret, and form-urlencoded content. The body carries the `authorization_code` grant type, the code and the redirect URI.

```bash
curl -X POST "https://zoom.us/oauth/token" \
  -H "Authorization: Basic $(printf '%s:%s' "$ZOOM_CLIENT_ID" "$ZOOM_CLIENT_SECRET" | base64)" \
  -H "Content-Type: application/x-www-form-urlencoded" \
  -d "grant_type=authorization_code&code=$ZOOM_AUTH_CODE&redirect_uri=$ZOOM_REDIRECT_URI"
```

The runbook requires `redirect_uri` to exactly match the Marketplace configuration.